Whenever a `404` arrives, the sync service at a dental supplies wholesaler assumes that the Slack channel is gone and erases its stored ID. This morning it erased a channel that still exists.

The service calls the Claude Tag API, a beta available only to Claude Enterprise organizations, and it ignored the error code. The response carried `environment_not_found`:

```text
settings.environment_id: names no environment the organization can use
```

Here the missing thing is in the settings. The environment setting names no environment or runner pool that the organization can use for this channel, so the fix is to correct `settings.environment_id`, not the ID in the path. The service should check `error.details.error_code` before it treats a `404` as a lost channel. Among the settings and channel errors, `environment_not_found` is the only one with status `404`; the others have status `400`.